`UploadZraFile` is the Zoom Revenue Accelerator API operation that uploads a file, called with POST `/zra/files`. The Zoom plugin's `revenue-accelerator.md` reference lists it in the Conversations tag beside two endpoints for multipart uploads:

```
POST /zra/files
POST /zra/files/multipart
POST /zra/files/multipart/upload_events
```

The second endpoint uploads a multipart file, and the third initiates and completes a multipart upload.